An override, in the workspace list response of Claude Platform's Rate Limits API, is a limit stored for the workspace itself, and overrides are all that this response lists by default. A rate limit group that's absent has no override and inherits the organization-level limit. There are two ways to see those inherited values: pass `include_inherited=true` to the workspace endpoint, or query the organization endpoint.